Isolation testing and coexistence testing are both required before an enterprise approves an Agent Skill for production. The first evaluates the Skill alone, and the second evaluates it alongside the existing Skills that Claude has available. Reviewers verify triggering accuracy, output quality, and the absence of regressions across the active Skill set. Both belong to the test step of the Skill lifecycle.